**`restartOnCrash` and `maxRestarts` in a Claude Code plugin's `lspServers` config**

`restartOnCrash` and `maxRestarts` are optional fields that govern restarts of a Claude Code plugin's language server. `restartOnCrash` defaults to `true` and decides whether the server restarts after it crashes. It also decides whether the server restarts after a startup timeout. Setting it to `false` leaves a crashed server stopped. `maxRestarts` is the number of restart attempts before giving up, and it can be zero or more.

```json
"go": {
  "command": "gopls",
  "extensionToLanguage": { ".go": "go" },
  "restartOnCrash": true,
  "maxRestarts": 3
}
```